**Choosing where a Claude Code mod runs during a test**

Claude Code runs mods, plugin code that hooks its events, in an order, and a test sometimes needs the mod under test at a particular position in it. Three positions can be requested from a TypeScript test file: `prepend`, `append`, and `builtin`. The request is a single call written at the top of the file, made once rather than inside each test. The helper that makes it is `tier`, which comes from the `claude-code/testing` module alongside the other test helpers.

```typescript
import { expect, test, tier } from 'claude-code/testing'

// One call, at the top of the file
tier('append')
```